A filter change in an HTML dashboard should touch only the elements that actually changed, not trigger a rebuild of the whole DOM (Document Object Model, the elements of the page). Chart updates that need to be coordinated should go through `requestAnimationFrame`. Both recommendations are DOM performance guidelines from the build-dashboard skill, which ships in the data plugin of Anthropic's knowledge-work-plugins repository.